**Q: We're still arguing about the rubric for our Claude app's eval. Can't I just kick off a tiny trial on five cases while the discussion continues? It's barely anything.**

Hold off until the discussion ends. A pilot, meaning a small trial run of the eval, still makes paid calls to Claude, however few cases it covers. Open design questions, such as the rubric (the criteria used to grade each output), should be settled first, and the person who owns the eval should give an explicit OK before the first paid call goes out. Quietly moving from "let's refine the rubric" to "I ran it" costs trust faster than it costs tokens, so the small size of the run doesn't excuse it.